The secure form in Claude's built-in browser accepts more than passwords: Claude can also use it to ask for a PIN, a security answer, or an API key. It is designed to keep whatever the user types out of the chat. If the site displays the value or keeps it on the page, however, Claude may be able to read it. Using the form for these values needs the latest version of Claude Desktop, and the form isn't available on every site.